**CA certificate versus server certificate: a side-by-side view for MCP tunnels in Claude Enterprise**

Bringing your own certificates to an MCP tunnel in Claude Enterprise means meeting up to two separate lists of rules. The first list covers the certificate authority (CA), the certificate that signs other certificates. Some of its rows apply to only one certificate option, either **Your own CA** or **Your own server certificate**. The second list covers the server certificate, and it applies only when you issue that certificate yourself.

| Property | CA certificate | Server certificate that you issue |
| --- | --- | --- |
| Files | One PEM-encoded certificate | `tls.crt` and `tls.key`, both PEM-encoded |
| Dates | Within its validity period | Within its validity period |
| Signature | SHA-256 or stronger | SHA-256 or stronger |
| RSA key | Only with **Your own server certificate**, 2,048 bits or larger | 2,048 bits or larger |
| ECDSA key | Named curve P-256, P-384, or P-521 | Named curve P-256, P-384, or P-521 |

The dates, the signature strength and the curves read the same in both columns. The RSA row is where the columns part. A 2,048-bit RSA key is a valid server key, but on the CA it depends on the option: **Your own server certificate** takes RSA or ECDSA, while **Your own CA** takes ECDSA alone and also needs more than 90 days of validity left.

Passphrases are ruled out in two places. The server key in `tls.key` must have none, and neither may the CA key under **Your own CA**.

When no CA exists yet, create it with ECDSA P-384. That key type satisfies the CA key rule under either option.